**Preflight checklist before creating an `mcp_oauth` credential in Claude Managed Agents**

Run through these checks before storing OAuth tokens in a vault, the beta Managed Agents resource that holds one end user's credentials.

**Does the MCP server use OAuth 2.0?** That is the case `mcp_oauth` is made for.

**Should Anthropic renew the token?** Include a `refresh` block, and Anthropic refreshes the access token for you when it expires.

**Which endpoint issued the refresh token?** Set `refresh.token_endpoint` to the token endpoint of that same OAuth flow. Every refresh request goes to this URL, and the field cannot be edited once the credential exists, so confirm it now.

**How does the refresh call authenticate?** Pick one value for `refresh.token_endpoint_auth.type`:

| Value | Meaning |
|---|---|
| `none` | Public client |
| `client_secret_basic` | Client secret through HTTP Basic authentication |
| `client_secret_post` | Client secret in the POST body |

**Does any code expect to read secrets back?** Remove that expectation. `access_token`, `refresh_token` and `client_secret` are write-only and never returned in API responses, and the same holds for `token` and `secret_value` on other credential types.

With the answers in hand, make the call. This Python example uses an existing `vault`:

```python
credential = client.beta.vaults.credentials.create(
    vault_id=vault.id,
    display_name="Alice's Slack",
    auth={
        "type": "mcp_oauth",
        "mcp_server_url": "https://mcp.slack.com/mcp",
        "access_token": "xoxp-...",
        "expires_at": "2099-12-31T23:59:59Z",
        "refresh": {
            "token_endpoint": "https://slack.com/api/oauth.v2.user.access",
            "client_id": "1234567890.0987654321",
            "scope": "channels:read chat:write",
            "refresh_token": "xoxe-1-...",
            "token_endpoint_auth": {
                "type": "client_secret_post",
                "client_secret": "abc123...",
            },
        },
    },
)
```